**Four ways a rubric criterion distorts an eval**

Grading open-ended output from a Claude-powered application often relies on a rubric: written criteria that a second Claude call, the judge, applies to each response. Individual criteria go wrong in recognizable ways, and each has a remedy.

The first fault is narrowness. People tend to describe quality through one example, such as a complaint that the app should not cite Wikipedia. The underlying concern is credibility, so the criterion should read "cites credible sources" and name no particular site.

The second is overlap. Two lines can differ in wording while measuring one property. A rubric with both "avoids padding" and "is concise" may count length twice. Comparing the criteria with one another, and confirming that no two score the same underlying thing, guards against this.

The third is a tradeoff forced into a yes-or-no form. "Shorter is better, but not at the cost of completeness" describes a balance between two goods. A hard cutoff reduces each response to pass or fail and loses how the two qualities move against each other. A continuous measure keeps that information, and a cutoff remains available to anyone who wants to apply one later.

The fourth is a false premise. Rubric text is generated text and is no less liable to hallucination than other model output. A line such as "the API returns field X" states something that documentation or code can confirm, and it deserves that confirmation before grading depends on it.